Six firms, Accenture, Bain & Company, Boston Consulting Group, Capgemini, Cognizant and Deloitte, share the same label in the Claude marketplace's directory of experts for organization-wide Claude rollouts. All six are displayed together in the first group on that Service partners page, and the tier that they hold is called Global Premier.